**Plugin Resource Validation pattern**

Plugin Resource Validation, from the plugin-dev plugin's command-development reference (`plugin-features-reference.md`, anthropics/claude-plugins-official), verifies that a Claude Code plugin's own resources are available. The command declares `allowed-tools: Bash(test:*)` and tests paths under `${CLAUDE_PLUGIN_ROOT}`, the plugin directory's absolute path. It proceeds only when every check passes.

```markdown
---
description: Run analysis with plugin tools
allowed-tools: Bash(test:*)
---

Validate plugin setup:
- Config exists: !`test -f ${CLAUDE_PLUGIN_ROOT}/config.json && echo "✓" || echo "✗"`
- Scripts exist: !`test -d ${CLAUDE_PLUGIN_ROOT}/scripts && echo "✓" || echo "✗"`
- Tools available: !`test -x ${CLAUDE_PLUGIN_ROOT}/bin/analyze && echo "✓" || echo "✗"`

If all checks pass, proceed with analysis.
Otherwise, report missing components and installation steps.
```